A car-rental support bot built on Claude is about to enter a cost-reduction search. The previous owner's notes give a cost per conversation but don't say how it was computed, and most of the bot's input is served from the prompt cache.

That figure can't serve as a baseline yet. The reported cost of a single eval run can diverge severalfold across pricing bases. Cached input bills below fresh input, so a cache-adjusted accounting and a flat one separate fast at high cache rates like this bot's.

The new owner locks the pricing basis up front and states three things in the plan: which price sheet applies, whether costs are cache-adjusted, and whether rates are promo or standard. The baseline is recomputed on that basis, and every candidate's cost margin is later measured on the same one.